**AWS KMS, Google Cloud KMS, and Azure Key Vault as CMEK providers**

AWS KMS, Google Cloud KMS, and Azure Key Vault are the three services in which a customer-managed encryption key (CMEK) for Claude Platform can be created. The key has to exist in one of them before it is registered as an external key through the Admin API. Each provider's setup steps tell the developer to copy certain values, and those values must be kept for the registration call.